# Choosing Between python-pptx and Direct XML in the Pitch Agent's pitch-deck Skill

Anthropic's anthropics/financial-services repository includes the Pitch Agent, whose pitch-deck skill carries a file titled "PowerPoint XML Reference" at `plugins/agent-plugins/pitch-agent/skills/pitch-deck/reference/xml-reference.md`. The file collects patterns in OOXML, the XML format behind PowerPoint files, for editing slides programmatically. Its patterns are intended for "reference and targeted modifications," and it rules out building elements wholesale from them. The questions below follow its rules for choosing a method.

**Does python-pptx offer an API for the operation?** If so, use python-pptx. The reference names it as the tool for creating new tables, because the library handles cell structure and relationships automatically. It is also the tool for adding text boxes, inserting images and most shape creation.

**Are you creating a table from scratch or creating a shape for the first time?** Direct XML is never allowed here. Relationship management in a hand-built table is error-prone and will likely corrupt the file, and initial shape creation in raw XML risks a shape ID collision. The same ban covers anything else that python-pptx can accomplish.

**Does the element already exist, with a property out of the library's reach?** Direct XML editing is permitted in three cases only:

1. Modifying properties of existing elements that python-pptx doesn't expose.
2. Fine-tuning cell formatting after python-pptx has created the table.
3. Adjusting specific shape properties that the python-pptx API does not make available.

An operation that fits none of these three cases belongs to python-pptx.